**Q: I'm pretty new to all this. If I hook Claude up to MailerLite, is there anything for sorting my subscribers into buckets and moving them in or out?**

There is, and the word to look for is "groups". The MailerLite plugin for Claude, listed in the Claude marketplace, provides seven group tools. Four are named for the groups themselves: `list_groups`, `create_group`, `update_group` and `delete_group`. The other three concern the subscribers in a group: `get_group_subscribers`, `assign_subscriber_to_group` and `unassign_subscriber_from_group`. For moving someone in or out, the last two names are the ones that match your question. The MailerLite listing says you work with the plugin through natural language prompts.